**In a Zoom Contact Center notes app, I clear the draft on `onEngagementContextChange`, right?**

No. In the Zoom plugin's agent notes app scenario, part of the contact-center skill in Anthropic's knowledge-work-plugins repository, the two engagement events have different jobs. On `onEngagementContextChange`, the app swaps its UI state to the selected engagement. Notes are stored by `engagementId`, so they follow the agent's switch from one engagement to the next. Finalizing or clearing the engagement draft belongs to the other event: the app does that when `onEngagementStatusChange` reports `end`. A context change therefore updates what the agent sees, and the `end` status closes out the draft.